A game studio's coding agent on Claude Opus 5.6 has an output limit sized for the code it visibly returns. The developer plans to raise the agent's effort level, the setting for how many tokens Claude spends, and wonders whether that limit is still adequate.

On Claude Opus 5.6, thinking tokens count against `max_tokens` even if the thinking content never appears in the response. A limit based on visible text alone leaves no room for them. The field is spelled `maxTokens` in Java and PHP, and `MaxTokens` in C# and Go.

For agentic coding like this studio's, the recommended limit is 128,000 tokens, the most the model allows. For other kinds of work at `xhigh` or `max` effort, 64,000 is the starting value. Limits of that size call for streaming the response, so the developer should switch streaming on along with the larger `max_tokens`.